The Compliance API sandbox for all endpoints is built in three steps:

1. Contact an Anthropic representative to provision a Claude Enterprise sandbox organization. On an existing Claude Enterprise organization, the primary owner can enable the Compliance API directly in claude.ai.
2. Create a Claude Console organization at `platform.claude.com`, using the same email address.
3. Link the two organizations under a shared parent.